An MCP client handling `skill://acme/billing/refunds/SKILL.md` must never look up `acme` in DNS or try to resolve it over the network. The segment lands where RFC 3986 places a URI's authority only because it comes first in the path that locates the skill directory, and that placement means nothing special for Agent Skills served over MCP. The prohibition is a MUST NOT covering the first `<skill-path>` segment, set by SEP-2640 (MCP Skills Extension, created 2026-04-23).